At a weekend game jam, a developer adds Claude-written villager dialogue to a farming game's C# tooling. Her first draft has a string constant holding the API key, which she blanks by hand before every commit and sometimes forgets.

The constant can go. With the Anthropic C# SDK, an `AnthropicClient` constructed with no options looks for credentials in the environment:

```csharp
using Anthropic;

AnthropicClient client = new();
```

It can draw on any of three things: the `ANTHROPIC_API_KEY` environment variable, the `ANTHROPIC_AUTH_TOKEN` environment variable, or a profile created by running `ant auth login`. This form is preferred for local development, since nothing secret is hardcoded. She provides one of the three on her machine and commits the file as it stands.

If she relies on the login profile, she must leave the client's `ApiKey` property unassigned. Setting it, even to null, stops the client from reading that profile.